An event planner wants only the chat discussions where Sarah attached a file, and she types filters like `from:sarah` and `type:file`. Her chat tool may spell such filters differently, so the search-strategy skill in Anthropic's enterprise-search plugin includes a mapping from these enterprise filters to the syntax of ~~chat, the placeholder for whichever chat tool is connected.

Three filters have special handling. `type:thread` becomes `is:thread`, and `type:file` becomes `has:file`. `from:sarah` can stay as `from:sarah` or become `from:<@USERID>`. The rest carry over unchanged: `in:engineering` stays `in:engineering`, `after:2025-01-01` stays `after:2025-01-01`, and `before:2025-02-01` stays `before:2025-02-01`. For the planner's request, `type:file` turns into `has:file`, and the author filter takes either form. One of the skill's own keyword examples uses the user ID form:

```
query: "from:<@UserID> aurora"
```